Three configurations can keep a self-hosted Claude Managed Agents server from starting: a setup for several tenants, a `retention_age` below `672h`, and a `mail` section that has a `mail.username` without a password or a password without a `mail.username`. These startup failures apply when an operator has explicitly turned on risk detection, the feature that flags risky sessions. The setting involved is `risk_detection.serve`, given the value `true`. Its default already offers the feature if the server is able to run it, and `false` is the value that disables it.